**Telling whether anything stayed behind**

After removing the last copy of a Claude Code plugin, Noor, a QA engineer, browses her home folder by hand to see whether its files are gone before the next clean test run.

Claude Code reports this itself. When data remains after a plugin's only remaining installation is uninstalled, `claude plugin uninstall --json` shows `keptData: true`. In a session, `/plugin` shows `· data preserved` if it asked about the data. Examples of such cases are passing `--keep-data` or choosing to keep the data, another installed plugin sharing the folder `~/.claude/plugins/data/<id>/`, and Claude Code being unable to read back its list of installed plugins.

```bash
claude plugin uninstall formatter@my-marketplace --json
```

Noor should check her version first. Unless she chose to keep the data, `keptData: true` and `· data preserved` require Claude Code v2.1.281 or later.